A backend developer for a gym chain's reporting page needs to know how long automatic query repair can continue, and what his code receives when Claude never produces working SQL.

In the Claude Cookbook's Text to SQL guide (September 23, 2024), the self-improvement loop executes Claude's SQL and asks for a rewrite after an error. Its Python function `generate_prompt_with_self_improvement` defaults to `max_attempts=3`, a value to adjust for the use case and performance requirements. It returns `sql, result` at the first successful execution and `None, None` if every attempt fails, so the caller checks the first value:

```python
user_query = "What is the average salary of employees in each department?"
final_sql, result = generate_prompt_with_self_improvement(user_query, max_attempts=5)
if final_sql:
    print(final_sql)
else:
    print("Failed to generate a valid SQL query.")
```

Omitting `max_attempts` gives three attempts in total.